**We want different users of the Claude Office add-in to send traces to different collectors. My plan was to write the `otlp_*` values as per-user Entra extension attributes. Will that do it?**

No. Anthropic's Entra app doesn't carry the `otlp_*` keys as extension attributes, the per-user values that ride inside the Entra token. The manifest won't vary them either: setting `otlp_endpoint`, `otlp_headers` and `otlp_resource_attributes` there applies one OpenTelemetry collector org-wide. Per-user telemetry routing belongs in the bootstrap endpoint, the HTTPS service you host at `bootstrap_url`, whose JSON response overrides manifest values for each user. The `bootstrap` document in the `claude-for-msft-365-install` plugin covers telemetry.